**Python SDK: how do I start a Managed Agents session on the memory a dream produced?**

Pull the store ID out of the dream's `outputs`, then pass it in the new session's `resources`. A dream is the research-preview Claude Managed Agents job that builds a reorganized memory store from an existing store and past sessions. Its output is fully populated once `status` is `completed`. Here `dream` is the retrieved dream, and `agent_id` and `environment_id` are your own IDs:

```python
output_store_id = next(
    output.memory_store_id for output in dream.outputs if output.type == "memory_store"
)

session = client.beta.sessions.create(
    agent=agent_id,
    environment_id=environment_id,
    resources=[
        {"type": "memory_store", "memory_store_id": output_store_id},
    ],
)
```

The `next(...)` expression picks the first output whose `type` is `memory_store` and reads its `memory_store_id`.